**Workflow run events and threads in Claude Managed Agents**

A workflow run in Claude Managed Agents (beta header `managed-agents-2026-04-01`) is the server's background execution of a program that runs many agents. It can be observed in two places. Run events arrive on the event stream of the session itself. Each agent that takes part in the run works in a session thread, and you can list those threads, read them and stream them. Workflow runs come from dynamic workflows, which use the `multiagent_20261001` type and are therefore not available on Amazon Bedrock.